Airmail's MCP server, offered as a plugin in the Claude marketplace for the Airmail email client on macOS, lists ten tools for handling messages. They are mark_messages, archive_messages, trash_messages, move_messages, copy_messages, snooze_messages, delete_messages, add_to_list, empty_folder and refresh_inbox. Note that trash_messages and delete_messages appear as separate tools, as do move_messages and copy_messages.